`read:rbac_groups` lets an Enterprise Admin API key see groups and the people in them. Its counterpart, `write:rbac_groups`, handles changes: creating a group, renaming it, deleting it, and adding or removing its members. These two belong to Admin API user management but are distinct from `read:members` and `write:members`, which deal with organization members, invites, and roles.